**Some of our history edits exist for real product reasons, so I can't just delete them. Which kinds can be reshaped to keep Claude Fable 5.2's reasoning intact?**

Check whether they fall in Tier 2, the "fixable" group of preserved-thinking breaks on the Claude API. It has four causes: a tool set changed mid-conversation, a same-name tool's description or schema rebuilt, a per-turn reminder injected and later stripped, and tail state re-rendered every turn. Each alters content that earlier `thinking` signatures recorded. The fix is the append-only recipe, which adds new content and leaves what was already sent unchanged. One caveat applies: a same-name description or schema change has an append-only form only under the `inline-tools-2026-09-15` beta.